**`claude_survey_responses_exported`**

The Compliance API activity type `claude_survey_responses_exported` records an organization admin downloading a survey's responses as a CSV file. The file has one row per response. Each row holds the member's email address, the groups, department and cost center they were invited through, the product they answered in, the submission time, and their answers. The email address is blank if it is no longer available, for example because the member left the organization.